**From a narrow opening to a closed door**

A greenhouse automation company let Claude make `GET` requests to one folder on a supplier's server. That server now returns corrupted data, and the engineer wants the rule to refuse everything sent there.

The rule is an allow entry, a type of domain entry in a Claude Tag Bundle. With the Claude Tag API (beta, Claude Enterprise organizations only), this Python update makes it a block entry for every request to its hosts:

```python
client = anthropic.Anthropic()

domain = client.beta.organization.claude_tag.bundles.domains.update(
    "apr_01Tk7mWb4XcQ9dF2yLs8Vn3e",
    bundle_id="capp_011CZkZjLP1cWxj5EtMmdgbq",
    match={"ports": None, "methods": None, "path_patterns": None},
    action={"type": "block"},
)
```

All three `None` fields must accompany the new action. Two gaps remain in an Anthropic-hosted environment. If this Bundle is attached to a workspace, a Bundle attached to a channel can still allow the host. The fetch tool and plain HTTP requests follow the environment's network access setting.